Three people tune the instructions of a real-estate listing writer. To tell revisions apart, they keep a shared spreadsheet with a hand-typed counter, and someone regularly forgets to bump it.

Claude Managed Agents (beta) keeps the count itself. An agent is a reusable configuration of model, system prompt, tools, MCP servers and skills, and each one carries a `version`. The number starts at 1, so the creation response shows `"version": 1`. It then increments each time an update changes the agent.

When a teammate rewrites the listing writer's `system` prompt through an update, the agent moves from version 1 to version 2, and the next update that changes it produces version 3. The team can record that `version` value next to sample listings in place of the spreadsheet counter.